An IT administrator at a manufacturing company manages Claude Code for its engineers. Her team has decided, for now, that engineers working in the terminal and in VS Code shouldn't have Claude making permission decisions for them. She needs one central switch.

The feature in question is auto mode, the Claude Code permissions mode Anthropic introduced on March 24, 2026, where Claude decides permissions and a classifier reviews each tool call before it runs. Anthropic said at launch that it would soon be available for all Claude Code users on Enterprise, Team, and Claude API plans. To disable it for the CLI (the command-line interface) and the VS Code extension, an admin sets this in managed settings:

```
"disableAutoMode": "disable"
```

The Claude desktop app is handled separately. Auto mode is disabled there by default and is toggled using Organization Settings -> Claude Code.